**Identifying the flagged messages inside a review case**

Every compliance review case from the Claude API's beta `GET /v1/compliance/review/cases` endpoint names one or more flagged messages, all delivered in a single list with no paging. A message is identified by `item_id`, and its owning user profile by `user_profile_id`. A null profile ID has two possible meanings: the message never belonged to a profile, or the profile cannot be looked up anymore. The list is the case's `transcripts` array.

```json
"transcripts": [
  { "item_id": "item_id", "user_profile_id": null }
]
```